`inference.credentials.send_as.header` and `inference.credentials.send_as.scheme` control how a self-hosted Claude Managed Agents server attaches its credential to model gateway requests under `inference.provider: gateway`. The `header` setting names the request header that carries the credential, and it defaults to `Authorization`. The `scheme` setting is the word placed before the credential, and it defaults to `Bearer`. That scheme default holds only for `Authorization`. With any other header, the default is no scheme.